**Planning a change window for reinstalling the Managed Agents sandbox chart after GKE removed `v1alpha1`. What's lost, what's kept, and what do users notice?**

For self-hosted Claude Managed Agents, the reinstall erases Helm's history for that release. Sandboxes, volumes, and network policies are kept. Users will notice that no session gets a sandbox until the reinstall is complete.

Keep the edits to the sandbox values file (`cma-values.yaml`) small:

* Remove `gke.sandboxAPIVersion` if you set it.
* Confirm that any `image.tag` or `image.references` matches the release your server runs.
* Leave every other `egress` and `gke` value exactly as it is.

The last rule exists because reinstalling doesn't remove old policies. Start only after the cluster stops listing `v1alpha1`.